Hana builds internal tooling at a game studio, and she needs complete copies of the long responses Claude Code receives. Her exported logs only give her the first part of each one.

File mode of Claude Code's raw body logging solves this. With telemetry and a logs exporter enabled, she points `OTEL_LOG_RAW_API_BODIES` at a directory:

```bash
export OTEL_LOG_RAW_API_BODIES=file:/home/hana/claude-bodies
```

In the `file:<dir>` form, the OpenTelemetry event `claude_code.api_response_body` no longer carries an inline `body`. It carries `body_ref`, the absolute path to a `<dir>/<request_id>.response.json` file that contains the untruncated body.

Hana also charts response sizes, so she has to watch the units. The `body_length` attribute always gives the untruncated length, but it counts UTF-8 bytes in file mode and UTF-16 code units when `OTEL_LOG_RAW_API_BODIES=1`. Numbers collected before and after her switch are measured differently.